**For convenience I was going to run the browser, my agent code and my usual Chrome profile in one container. Is that OK with the Anthropic Python SDK's browser toolset?**

That setup breaks the isolation that `browser_toolset_20260801` calls for, since visited pages can try to pull files off the host. Give the browser one container or VM per session, and start it with a fresh profile and no credentials.

Limit mounts to the upload roots and the download directory. The browser should share no filesystem with any other tool the model can call.

Your agent code belongs elsewhere. The model loop, the toolset object and the API key all stay outside the browser's container or VM.